**Can a brand font or brand color go on "Continue with Claude"?**

No. Swapping in a company typeface, recoloring the background, or enlarging the logo while the words stay small all fall outside the permitted changes. A designer is left with two choices, how big the control is and whether it appears light or dark. These limits govern the Claude button, which Claude Platform OAuth uses for sign-in with Claude and for Linked billing ("Link your Claude organization"). That service is prerelease (beta) software: it can change during the beta and might not suit production.